A cron job at a ski-resort conditions app sends Claude a throwaway message every five minutes, purely to detect whether the company's encryption key still works. The Claude API can push that news instead.

For customer-managed encryption keys (CMEK), an organization with organization webhooks (beta) can get an event after someone disables a key or removes Anthropic's access to it. A second event comes when the key works again, which gives the team a signal both to raise an alert and to clear it.

There are cases in which no encryption key event is sent, so silence isn't proof that the key is healthy. The app should still handle failures in its own request code: while the key is disabled, Messages API requests in a workspace that uses it return a 400 error with the code `cmek_key_disabled`.